**Briefing: the Runpod plugin in the Claude marketplace**

Runpod has a plugin in the Claude marketplace, listed at https://claude.com/marketplace/plugins/runpod. The listing carries the "Anthropic verified" label and describes the plugin as the "Official Runpod agent skills and MCP server." Two components are named in that description. One is the set of official Runpod agent skills. The other is an MCP server, where MCP stands for Model Context Protocol.

The plugin's practical purpose is running Runpod tasks. Its listing names four areas in which those tasks fall: pods, serverless, templates and volumes. It also names two tools with which the tasks are run, runpodctl and flash.

Task execution is not the whole of what the Runpod plugin contains. Alongside it come two kinds of instructional material, which the listing calls "conceptual guidance and worked golden paths." The first is explanation at the level of concepts, and the second consists of paths that have been worked through.

In summary form, the Runpod plugin's marketplace entry reads as follows:

- Status: Anthropic verified.
- Components: the official Runpod agent skills and an MCP server.
- Task areas: pods, serverless, templates and volumes.
- Tools for running tasks: runpodctl and flash.
- Additional material: conceptual guidance and worked golden paths.